"If you want your team of five to feel like a team of 15, use Claude," reads a quotation in a Claude customer case study about a Texas food bank. It continues: "It allows more focused and precise work." The speaker was an early adopter of Claude at Montgomery County Food Bank, Marketing and Communications Manager Jay Martin.